**Modeling EFS status with two value sets**

A developer defining types for customers' Enterprise Frontier Safeguards (EFS) status on Claude Platform needs two separate sets of values. The overall `status` takes three: `pending`, `active`, and `rejected`. Each entry under `features`, the part that spells out what the approval covers, has a `status` with only two: `active` and `inactive`. The word `active` is the one value common to both sets. Both levels belong to the `programs.efs` object on the customer's user profile, which the API reference lists as `user_profile_efs_program` on `user_profiles`.